Devon has spent two hours in a terminal with Claude Code tracking down a failed deployment. He wants the steps written up for the on-call rotation and expects to reread them on his phone on the train.

Claude Docs covers both ends. In Claude Code, he can ask Claude to turn the current session into a spec, runbook, or readout. In the terminal, Claude gives him a link to open the doc on the web; in Claude Code on desktop, the doc opens in the side panel instead.

On the train, the Claude app for iOS and Android lets him open the runbook from the Artifacts tab to view it full screen, and he can edit it there. He can also ask for a new doc in any mobile conversation and check back later for the result. Claude on web and desktop supports docs too, from any conversation or the Artifacts tab.